**Do I need to restore from backup? The self-hosted Claude Managed Agents migration was refused with `servers of another release are still running`.**

A refusal of this kind leaves your database unchanged, so the migration did nothing that you'd have to undo. Go back to the "Stop running work" step of the upgrade, repeat the procedure from there, and confirm that every server actually stops.

There's one timing detail that can trip up a quick retry. A server that failed to shut down cleanly is still counted as running for 20 seconds. If any of yours went down that way, let those 20 seconds pass before you try again.